**Q: My plugin is listed in `marketplace.json` with the right path, and it isn't a submodule. It still doesn't show on the Plugins page. Our repo uses LFS for a lot of file types, if that matters.**

It can matter. In Claude Desktop on 3P, a marketplace plugin can be missing from the **Plugins** page when its `plugin.json` is stored in Git Large File Storage (LFS). Claude Desktop doesn't fetch LFS files, and it installs a placeholder in place of each one.

To check, open the branch or commit that you use on the git host's website and look for `filter=lfs` in the `.gitattributes` files. If `plugin.json` is covered, the repository's owner needs to move it out of LFS and commit it as a regular file.